`CLAUDE_ENABLE_BYTE_WATCHDOG` is a Claude Code environment variable that overrides the byte-level streaming idle watchdog, a timer that closes a stalled streaming connection. A value of `1` force-enables the watchdog and `0` force-disables it. The value `0` has a second effect: it also turns off the first-byte deadline on connections where that deadline runs. Left unset, the watchdog is enabled for direct Anthropic API connections, for Claude Platform on AWS connections, and for streaming responses on gateway connections reached through `ANTHROPIC_BASE_URL` or `ANTHROPIC_AWS_BASE_URL`.

```bash
export CLAUDE_ENABLE_BYTE_WATCHDOG=1
claude
```